Which declared server does an MCP (Model Context Protocol) toolset belong to? In Claude Managed Agents, one shared string answers that. The `tools` entry `{"type": "mcp_toolset", "mcp_server_name": "linear"}` selects the `mcp_servers` entry `{"type": "url", "name": "linear", "url": "https://mcp.linear.app/mcp"}` because both say `linear`. None of the declaration's fields can be left out: `type` is `"url"`, `url` gives the Streamable HTTP endpoint, and the unique identifier that `mcp_server_name` references is the field called `name`.